**Q: Can I block web search in the Code part of Claude Desktop only? Some machines run older builds.**

Yes. Each `disabledBuiltinTools` entry on third-party deployments needs a `tool` string and may have a `surfaces` array of `claude` or `code`; omitting it means both. Just `WebSearch` and `WebFetch` can carry surfaces, and any other tool gets blocked everywhere.

Older versions skip an entry that has surfaces, leaving its tool on. If all entries have surfaces, those versions disable every tool, so include one plain entry such as `mcp__none__none`, a name that matches no tool:

```json
{
  "disabledBuiltinTools": [
    { "tool": "WebSearch", "surfaces": ["code"] },
    { "tool": "mcp__none__none" }
  ]
}
```